**What a revocation `503` has already changed**

`503` from the revocation endpoint of Claude Platform OAuth (beta) does not undo anything. Every connection that the request ended before it stopped remains ended, and a retry handles the rest. The retry's list covers only its own work. If the first attempt ended one connection and the retry ended `ocon_01HV9Z`, the response names the second alone:

```json
{
  "revoked_connection_ids": ["ocon_01HV9Z"]
}
```